**Saving a session to resume tomorrow: can I ignore the unfinished summary job?**

*My Python script persists the Claude conversation on exit. Sometimes the compaction future hasn't completed, and I just shut the executor down.*

Ignoring it loses a summary that is still on its way. With background compaction (beta, header `compact-2026-09-04`), the summary request runs beside the conversation and can outlast your loop. Wait for it and swap before you save or continue:

```python
if pending is not None:
    swap_in(history, pending.result(), sent)
executor.shutdown()
```

`pending.result()` waits for the compaction response. `swap_in` is your helper that replaces the first `sent` messages, the ones the request held, with the returned message when `stop_reason` is `"compaction"`. On any other value it leaves the full history alone. Save `history` after the swap.